**`message.content` in a Foundry response (Anthropic Python SDK)**

`message.content` holds the content blocks of the message that `client.messages.create` returns on an `AnthropicFoundry` client, the Foundry client of the Anthropic Python SDK. Each block has a `type`, and a block whose type is `"text"` carries its words in `block.text`. Printing the reply means looping over the blocks, checking the type, and printing the text of those that match.

```python
from anthropic import AnthropicFoundry

client = AnthropicFoundry(api_key="...", resource="my-resource")
message = client.messages.create(
    model="claude-sonnet-5-6",
    max_tokens=1024,
    messages=[{"role": "user", "content": "Hello!"}],
)

for block in message.content:
    if block.type == "text":
        print(block.text)
```